What should a function look like if Claude is going to call it? A developer adding table reservations to a board-game café's assistant has some required inputs, one optional input, and a capacity rule that can fail.

In the Anthropic Python SDK, the idiomatic tool for the tool runner (`client.beta.messages.tool_runner()`, in the beta namespace, which runs the tool loop) is a function decorated with `@beta_tool`:

```python
import json

from anthropic import beta_tool


@beta_tool
def reserve_table(start: str, players: list[str] | None = None) -> str:
    """Reserve a gaming table.

    Args:
        start: Start time in ISO 8601 format.
        players: Names of the people attending.
    """
    if players and len(players) > 6:
        raise ValueError("Too many players (max 6)")
    return json.dumps({"status": "reserved", "start": start})
```

Each parameter has a type hint, and the optional one gets a default. The docstring gives a description and an `Args:` entry per parameter. The return value is a `str`. On failure the function just raises, because the tool runner wraps errors internally.